Dictation is a feature of the Claude mobile apps, Claude for iOS and Claude for Android. It lets a person speak a prompt aloud instead of typing it on the phone's keyboard. The app converts the spoken words into text, and that text is what gets sent to Claude. English is supported, and support for other languages is in beta.